**Q: I'm about to open a pull request that edits `pyproject.toml` in claude-agent-sdk-python. My understanding is that the wheel builds get tested before it merges, not just at release time. Correct?**

Yes. In the repository for the Claude Agent SDK for Python, a pull request that touches the build scripts, `pyproject.toml` or the publish workflow triggers `build-wheel-check.yml`. That workflow does a dry run of the full build matrix, meaning the set of platform-specific wheel builds that a release uses. It also verifies, before the merge, that each wheel contains the bundled Claude Code CLI. Since `pyproject.toml` is one of the three kinds of change that set it off, your pull request will run the check.